Clio analyzes usage patterns while protecting user data. The way it does this is explained in "How does Clio analyze usage patterns while protecting user data?", an article in the Anthropic Privacy Center's Consumers collection for the Claude Free, Pro and Max plans. The same collection carries a related article, "How does Anthropic protect the personal data of Claude users?"